**SSO for Claude Desktop**

Single sign-on (SSO) can be made mandatory for all Claude Desktop users in a Team or Enterprise organization. Setup instructions exist for two protocols. SAML configuration is described in the support article [Setting up SSO](https://support.claude.com/en/articles/13132885-setting-up-single-sign-on-sso), and OIDC setup is covered in the [Claude Enterprise Administrator Guide](https://claude.com/resources/tutorials/claude-enterprise-administrator-guide).